**A leftover dependency entry needs two edits**

A version range such as `"^0.0.42"` belongs to the old Claude Code SDK package, so renaming the dependency alone leaves the entry half updated. When a TypeScript or JavaScript project still shows `@anthropic-ai/claude-code` in `package.json` after the npm uninstall and install steps, both parts of the line change. The range moves to a value like `"^0.3.0"`, and the name becomes that of the Claude Agent SDK package, `@anthropic-ai/claude-agent-sdk`.

```text
"@anthropic-ai/claude-agent-sdk": "^0.3.0"
```